**I ran Test setup and it passed. Why isn't my bucket "Active"?**

*Google Cloud Storage, first time doing this. The Claude Console shows "Ready" and I expected more.*

**Ready** is the right result at this stage. For customer-owned storage with Enterprise Frontier Safeguards (EFS, in beta), **Test setup** is the step that divides the first two statuses, and it works that way for both Amazon S3 and Google Cloud Storage:

- **Needs setup:** **Test setup** hasn't passed.
- **Ready:** the bucket passed **Test setup**, and no workspace uses it.
- **Active:** a workspace is set to use it.

Passing the test doesn't connect the bucket to anything. The status shows **Active** once a workspace is set to use the bucket, and Anthropic checks a bucket before a workspace first uses it.